**Small typos that can stop a Claude payment**

One dropped accent mark or one misspelled street name can cause a card to be declined when paying Anthropic for Claude. The decline is triggered by the mismatch between the address tied to the payment method and the address in the bank's records, even when the difference looks trivial. To rule this out, a customer compares the two carefully and corrects any difference in the billing address.